**One prospect buys Claude through AWS Marketplace and another has only a Claude subscription. Can either pay for its usage in our product?**

Neither can. Linked billing, the beta Claude Platform OAuth feature that charges Claude API requests to a customer's own Claude organization, requires that organization to pay Anthropic directly for its API usage, through prepaid credits or invoiced billing.

The first prospect is excluded because organizations billed through a cloud marketplace (AWS, Google Cloud, or Azure) aren't eligible. The second is excluded because an organization with only a Claude subscription, and no Claude API access of its own, isn't eligible either. You can still serve both: send their requests as ones you pay for, unless Anthropic has limited your organization to billing customers.